A podcast-transcript summarizer in Java shows a "Claude is busy" banner whenever it catches `OverloadedException`. One day a response says `overloaded_error`, but the generic server-error path runs. The response's HTTP status was 503.

Anthropic SDK error types go by HTTP status and error code, not by `error.type`, the type field in the Claude API's JSON error object. A 503 with `overloaded_error` counts as a 5xx, not a 529, so Java raises it under `InternalServerException` and the 529 class doesn't match.

To branch on `error.type`, read it from the SDK error:

- Python, TypeScript and Ruby: `type`
- C#: `Type`
- Go: `Type()`
- Java: `type()`
- PHP: `getType()`
- Rust: `error_type()`

The summarizer can check `type()`, which returns an `Optional` in Java, and show the banner for an overload under either status.